**Keeping an MCP tunnel up, or moving it, in Claude Enterprise**

Suppose an MCP tunnel has to keep answering after a host goes down, or has to leave its current cluster for another. Claude Enterprise covers both cases the same way: deploy a separate copy of the tunnel stack on another cluster or host and have it serve the existing tunnel. For a move, the new copy comes first and the old one is removed afterward. Each copy is called an install, and a single tunnel can have several installs.